Claude's effort comparison, one prompt tried at each effort level, lists supported models in five families:

- Opus: claude-opus-5-6, claude-opus-5-5, claude-opus-5, claude-opus-4-8, claude-opus-4-7, claude-opus-4-6, claude-opus-4-5-20251101
- Sonnet: claude-sonnet-5-6, claude-sonnet-5-5, claude-sonnet-5, claude-sonnet-4-6
- Haiku: claude-haiku-5-5
- Fable: claude-fable-5-2, claude-fable-5-1, claude-fable-5
- Mythos: claude-mythos-5-2, claude-mythos-5-1, claude-mythos-5, claude-mythos-preview

Effort sets the tokens that Claude spends on a response. Being on this list does not mean that a model offers every effort level.